**"Always allow" for a sandbox site**

The "always allow" choice for a site in the Claude Code sandbox became quicker to revoke in version 2.1.353, released December 18, 2026. Deleting the site's rule in `/permissions` ended the allowance right away, and no restart was needed. The release notes stated this behavior for foreground sessions.